Writing `github.com/acme/api` in a Claude Tag Bundle's repository list doesn't match any entry form. For a repository on github.com, the entry starts with the GitHub organization, as in `acme/api` or `acme/*`. A leading host segment is for GitHub Enterprise only and can never be `github.com`. In the Claude Tag API (beta, available to Claude Enterprise organizations only), those Enterprise forms are `host/owner/repo` for one repository and `host/owner/*` for a wildcard, and only the write access list takes them.